**Who Claude Code's screen reader mode is for**

The screen reader mode of the Claude Code CLI was built with screen reader users and for them. Its audience is wider than that group, though: the mode helps anyone who wants plain output, whether for a braille display, a slow connection, or a transcript. It turns the interface into plain, sequential text and needs Claude Code version 2.1.181 or later.